A clinical researcher named Tomás has never used an AI tool and assumes that any training on the subject expects a programming background. His colleague down the hall writes analysis pipelines all day and assumes the same training would be aimed at someone else. Both of them belong to the audience of AI Fluency for Scientists (beta), a course on Claude Academy. It was made for working scientists in the life sciences, whether their work is at the bench, computational or clinical. No AI experience is needed, so Tomás can start at the first lesson without preparing, and the computational colleague is covered by the same course.